While debugging a deployment assistant written in C#, a developer adds a line that prints every block of Claude's reply to the application log. She also considers a panel that shows users everything that came back. The assistant uses compaction, the Claude API's beta context management feature enabled with `Betas = ["compact-2026-01-12"]` on `client.Beta.Messages.Create`.

One block type needs to stay out of both. In the Anthropic C# SDK, the `Content` of a `BetaCompactionBlock` can hold secrets, so it should not be shown or logged. For debugging, record whether compaction worked, since `Content` is null on failure:

```csharp
if (block.TryPickCompaction(out BetaCompactionBlock? compaction))
{
    Console.WriteLine($"compacted: {compaction.Content is not null}");
}
```

The block still goes back to the API in the next request, wrapped as `new BetaContentBlockParam(block.Json)`.